# Code review: a reply builder for programmatic tool calls (Python)

This Python helper answers tool calls that Claude makes from code through programmatic tool calling on the Claude API. In that feature, Claude's script runs in a code execution container (tool version `code_execution_20260120` or later) and receives your tool results directly.

```python
def build_reply(tool_use_id, rows):
    return {
        "role": "user",
        "content": [
            {"type": "tool_result", "tool_use_id": tool_use_id, "content": str(rows)},
            {"type": "text", "text": "What should I do next?"},
        ],
    }
```

**Blocking: the trailing text block.** A message that answers pending programmatic calls must consist solely of `tool_result` blocks. Text after results is allowed for regular client-side calls, but it is invalid here.

**Change: the serialization.** Claude's code deserializes the result, so send machine-readable data such as JSON rather than a Python representation. Return only the fields that are needed, and spell out the JSON structure and field types in the tool's description.

**Keep: the string content.** A programmatic `tool_result` accepts a string or `text` blocks as `content`. Do not extend this helper to attach images or documents, because those block types and any others are rejected.

**Security: the origin of `rows`.** Results reach the script as strings and can hold anything, including code snippets or executable commands that the execution environment might process. If these rows come from an external source or from user input, validate them, since they pose a code injection risk when interpreted or run as code.

```python
import json

def build_reply(tool_use_id, rows):
    # rows must already be validated
    slim = [{"customer_id": r["customer_id"], "revenue": r["revenue"]} for r in rows]
    return {
        "role": "user",
        "content": [
            {"type": "tool_result", "tool_use_id": tool_use_id, "content": json.dumps(slim)},
        ],
    }
```